"Where is the button that sends a sample alert?" asks a QA engineer on a museum audio-guide app. He wants to watch a key failure and a bucket failure travel from Anthropic to staging.

No such trigger exists for these organization webhook events (beta, Claude API). `external_key.failed` and `external_key.recovered` start only from a real refusal by the organization's key management service. `external_storage.failed` and `external_storage.recovered` start only from Anthropic's daily check of customer-owned storage buckets. Neither group has a test event.

He can still exercise the handler's parsing by feeding it a payload in the event format himself:

```json
{
  "type": "event",
  "id": "whe_2b7e9d4c1a6f8035e2d9b6c3a0f51e84",
  "created_at": "2026-12-02T06:41:19.305127Z",
  "data": {
    "type": "external_storage.failed",
    "id": "estrg_01SDCCSbTxrXDpWc1phhtcfK",
    "organization_id": "org_011CZkZBj9RsYd3wNcHvKq6t"
  }
}
```

That fixture tests his code only; Anthropic plays no part in it.